Choosing an Anthropic product analytics API starts with the Claude product that the organization manages. A company on the Claude Platform uses the Claude Code Analytics API. A company on Claude Enterprise uses the Claude Enterprise Analytics API. That choice also settles provisioning, because the key type, the place where the key is made and the role allowed to make it all differ between these two APIs.